**Q: What happens if a publisher stuffs text like instructions to the model into one of the legal-builder-hub freshness fields?**

The value is rejected at install. The installer in the legal-builder-hub plugin, part of Anthropic's claude-for-legal repository, refuses free-form prose, multi-line strings, directives, role-change language, unusual unicode and encoded content in any of the freshness fields in a skill's frontmatter. Those fields are `last_verified`, `freshness_window`, `freshness_category` and `verified_against`.

The installer keeps a record of what was rejected. It writes the raw value to the install log in truncated and quoted form and never interprets it. It then treats the field as missing.